A finance dashboard for a fitness app maps Claude spending to project names. The developer's lookup script fetches every project's identifier, but the original one the company started with never appears.

The missing entry is the default workspace, which every Claude Platform organization has. Workspaces separate projects or teams, and each has an ID with the `wrkspc_` prefix. There are two places to look one up:

* The Claude Console Workspaces page (`platform.claude.com/settings/workspaces`) shows it in the **ID** column. The default workspace is listed there too.
* List Workspaces in the Admin API returns IDs programmatically, but leaves out the default workspace unless the request passes `include_default=true`.

For a single lookup, the developer can copy the value from the Console page. For the dashboard, adding `include_default=true` to the List Workspaces request brings the default workspace into the mapping.